Kwame is a cloud consultant piloting Claude in PowerPoint for two clients. One connects straight to Google Cloud Vertex AI, the other straight to Microsoft Foundry, with no gateway in between. Both pilots fail at connection with a complaint about a missing model.

In the Claude for M365 add-in, an error starting with "No Claude model" or "Model unavailable" means no Claude models were found on connecting. The check differs by path.

* On Bedrock direct or Vertex AI direct, confirm that at least one Claude model, Claude Sonnet 4.5 or later, is enabled in the account and region.
* On Foundry direct, confirm that at least one Claude model is deployed in the resource's Model catalog under its default deployment name, such as `claude-opus-4-8`. Custom deployment names don't meet the requirement.

Kwame checks the enabled models and region for the first client and the deployment names for the second.